**`inferenceStreamIdleTimeoutSec` in Claude Desktop on 3P**

`inferenceStreamIdleTimeoutSec` is the setting to raise when the provider needs longer before its first output on a large request from Claude Desktop on 3P (third-party). It also determines the timing of a buffering failure. If a proxy on the route buffers the provider's SSE `ping` events, the session sees no bytes, and each attempt fails after about five minutes. With the setting raised, each attempt fails later than that.